**Q: I'm new to this. If Claude puts skills, connectors, and plugins together on one page, how do I find just the connectors, or the plugins that are mine?**

Claude's Plugins page handles that through ordering and filters. Your own plugins come first in the list, ahead of the rest, so they are at the top when you look at the page. To see one type of item, use the quick filters, which narrow the list to skills or to connectors. For your case, the connectors filter trims the list down to connectors. The Plugins page replaced the separate Skills, Connectors, and Plugins tabs in Claude, and the filters are how you view skills or connectors apart from everything else.